Extended thinking (type `"enabled"`, deprecated) has Claude think at the start of each assistant turn, with two exceptions in which the Claude API serves the request with thinking off. One is a request whose final assistant turn doesn't start with a thinking block. The other is a prefilled response, where the request supplies the beginning of Claude's reply, on models that accept prefill.